The 3-statement-model skill in Anthropic's anthropics/financial-services repository gives Claude specific instructions for running inside Excel as an Office Add-in, where it uses Office JS directly. Formulas are written through `range.formulas`:

```js
range.formulas = [["=D14*(1+Assumptions!$B$5)"]]
```

Claude is told never to use `range.values` for derived cells and to move between tabs with `context.workbook.worksheets.getItem(...)`. Excel computes natively, so there is no separate recalculation step.